**Re-sync** is the button that syncs a plugin marketplace right away in a Claude Team or Enterprise organization. It's on the marketplace's page in **Organization settings**, and the same action is in the marketplace's row menu on the **Marketplaces** tab or page. In some cases the button reads **Check for updates** instead. Apart from this button, only one thing starts a sync: a push to the repository's default branch while **Sync automatically** is on. No scheduled sync exists.